Every 429 that a logistics firm's sync worker receives slows its whole queue, since the developer assumed the status always means too much traffic. Throughput now collapses whenever the worker reaches one enormous Cowork conversation.

The worker reads transcripts through the Compliance API (Claude Enterprise only) at `GET /v1/compliance/apps/sessions/local/{session_id}/messages`, the endpoint for sessions on users' machines. On a very large session, that endpoint might answer with a 429 whose `error.details.error_code` is `transcript_read_server_busy`. That code does not mean the organization exceeded a rate limit.

The worker should check the code, wait the number of seconds given in the `retry-after` header, and send the identical request again. If the request carried a `page` value, the retry keeps that same value. This differs from the other large-session error, a 400 saying the page is too large to read, which should not be retried.